The `page` query parameter of `GET /v1/organizations/spend_limits/effective` takes an opaque cursor that selects the next page of results. On this beta Claude API endpoint, List Effective Spend Limits for Claude Enterprise organizations only, the cursor comes from the `next_page` field of the previous response, which is either a string or null. In the request below, `$NEXT_PAGE` holds that value.

```bash
curl -G https://api.anthropic.com/v1/organizations/spend_limits/effective \
    --data-urlencode "page=$NEXT_PAGE" \
    -H 'anthropic-version: 2026-10-21' \
    -H "Authorization: Bearer $ANTHROPIC_API_KEY"
```